**A "creativity" slider that breaks every request**

An interactive-fiction app has a slider that makes the narrator tamer or wilder. Since the team added Claude Sonnet 5 to the model menu, each story turn on that model fails with a 400 error.

The slider writes its value into `temperature`, and Claude Sonnet 5 rejects that: setting `temperature`, `top_p`, or `top_k` in a request to `claude-sonnet-5` returns a 400 error. Any one of the three is enough, so replacing `temperature` with `top_p` or `top_k` fails the same way.

The fix is to leave all three out. In Python, with the request parameters held in a dictionary called `params`:

```python
if params["model"] == "claude-sonnet-5":
    for key in ("temperature", "top_p", "top_k"):
        params.pop(key, None)
```

The team also hides the slider when Claude Sonnet 5 is selected.